**`stop_hook_active` and `last_assistant_message` in `SubagentStopHookInput`**

These two fields belong to `SubagentStopHookInput`, the input that the Claude Agent SDK for Python passes to hook callbacks for `SubagentStop` events. `stop_hook_active` is a required boolean, and it is `True` when the subagent is already continuing because of a stop hook. `last_assistant_message` is an optional string containing the text of the subagent's last message. Since it is declared `NotRequired`, the key can be missing from the dictionary.

```python
stop_hook_active: bool
last_assistant_message: NotRequired[str]
```